**Identifying an organization that left its parent**

When an organization is detached from its parent organization, the Claude Compliance API logs both sides of the separation. The former parent appears in `parent_organization_id`. For the organization that left, prefer `detached_organization_uuid` over `detached_organization_id`, a deprecated field with values like "org_01HX...", while allowing for older events that predate the UUID field and therefore lack it. In `GET /v1/compliance/activities` results, the activity type is `parent_organization_child_detached`.